FCF Conversion, as defined by the comps-analysis skill in Anthropic's financial-services repository, is free cash flow (FCF) divided by operating cash flow. The skill, which guides Claude in building comparable company analyses, lists it next to FCF Margin, a ratio with the same numerator and a different denominator:

```excel
FCF Margin = Free Cash Flow / Revenue
FCF Conversion = FCF / Operating Cash Flow
```

The margin measures free cash flow against revenue, while conversion measures it against operating cash flow.